A procurement analyst is comparing AI vendors and thinks the most telling evidence is what employees pick when several models sit side by side. She looks for a company that ran things that way.

TELUS did, through Fuel iX, its proprietary generative AI platform that offers team members multiple models. Justin Watts, Distinguished Engineer at TELUS, described the outcome in Anthropic's customer story: "When TELUS gave our team access to multiple AI models through Fuel iX, Claude became the overwhelming choice." He added that "The platform processes 100 billion tokens monthly, and Claude is the preferred model for some of our most complex and creative tasks." Tokens are the units of text that a model reads and writes. The monthly figure describes the whole platform, and both statements are Watts's own account.